**Every item in my nightly Claude batch repeats the same long style guide. Is there a way to pay less for that repeated text, on top of what batching already saves?**

Yes, use prompt caching, where you mark shared prompt content with `cache_control` so that requests can reuse it. The Message Batches API supports it, and it can reduce both cost and processing time for batch requests. The prompt caching discount can stack with the Message Batches discount, so using both features together can save more than using either alone.

One caveat matters for budgeting: cache hits in a batch are best-effort. Batch requests are processed asynchronously and concurrently, so there is no guarantee that a given request will read your style guide from the cache.